`POST /v1/deployments/{deployment_id}/run` is the RunDeployment endpoint in Claude Managed Agents (beta). A scheduled deployment normally runs its agent on a cron schedule, but this call starts a run right away, outside that schedule. The run carries `trigger_context.type: "manual"`. A paused deployment accepts the call too, since pausing suppresses only the scheduled triggers.